Where does the `file_id` in a Claude API message request come from? It comes from the upload step of the Files API. When a Go program uploads a file, the response is a metadata value, and the program keeps one field of it for later messages that refer to the file. In the Claude API Go SDK, version 1.65.0 or later with no beta header, that field is `ID` on the result of `client.Files.Upload`.

```go
meta, err := client.Files.Upload(ctx, anthropic.FileUploadParams{
    File: anthropic.File(report, "report.pdf", "application/pdf"),
})
fileID := meta.ID // the file_id for later message requests
```